Cowork's safety measures, which Anthropic has implemented, include model training and content classifiers. They lower exposure without removing it: the risk of a prompt injection attack in Cowork is still non-zero. A prompt injection attack places instructions inside material that Claude processes in an attempt to steer its actions. Owners on Team and Enterprise plans, where members see Chat and Cowork as separate options, can share Anthropic's "Use Cowork safely" guidance with members, who are expected to take precautions of their own.